Priya has built a server that lets Claude look up shipments in her logistics company's system, and she wants it listed in Anthropic's directory. She would rather find problems herself than learn about them from a rejection.

The connector pre-submission checklist is written for her case. It covers what Anthropic checks on an MCP connector (a server that exposes tools to Claude) submitted to the directory, including tool design, prompt-injection patterns, and functional quality. It is organized around the most common rejection reasons, so authors can correct them before submitting. Priya can work through tool design, then server behavior, then what to include with the submission, and test every tool before opening the portal.

The full legal text behind the criteria is the Anthropic Software Directory Policy. Her colleague, who is submitting a plugin, uses the separate plugin pre-submission checklist instead.